**Q: I saw that the ip-legal infringement memo gives a GREEN, YELLOW or RED result. So that color is the official finding on infringement, right?**

No, the color is a triage result, not a finding. In the infringement-triage skill of Anthropic's claude-for-legal repository, the memo template used in all modes says so in its title. It opens with the work-product header taken from `## Outputs` in `~/.claude/plugins/config/claude-for-legal/ip-legal/CLAUDE.md`, followed by this title line:

```markdown
# Infringement Triage — [Trademark | Copyright | Patent | Trade Secret] (NOT A FINDING)
```

After a disclaimer paragraph, the result appears with one sentence of reasoning:

```markdown
**Triage result:** [GREEN / YELLOW / RED — one sentence why]
```

The template states that a conclusion requires an attorney's judgment.